**Semgrep plugin: static analysis inside Claude Code**

The Semgrep plugin integrates Semgrep's static analysis engine directly into the Claude Code workflow. Static analysis means examining code without running it. With the plugin in place, files are scanned automatically after every edit. The marketplace listing names three examples of the issues that these scans look for: injection flaws, hardcoded secrets and insecure patterns.